The National Domestic Workers Alliance (NDWA) runs elected leadership councils for its three main sectors: nannies, cleaners, and home care workers. It also has an AI working group that meets monthly with the product team to weigh in on design decisions and content accuracy. Workers chose the name and logo of Ask Aya, NDWA's Claude-based tool, and helped design and vet it through the same board and council structures used for policy work. President Ai-jen Poo said of her elected worker bosses, "If they say no AI, it's no AI."